A night-shift press operator named Deon notices a burr on a batch of brackets and assumes that reporting it formally is the inspector's job, so he plans to leave a sticky note.

The `ncr-writeup` skill in Anthropic's Claude for Manufacturing plugin treats it differently. It defines a nonconformance report (NCR) as the formal record that something did not meet its requirement, written by whoever found it. That person may be an inspector, an operator, or someone who has a customer complaint land in their inbox. Deon counts, because he found the problem. The skill lists operator reports among its inputs, alongside inspector notes and complaint emails, and accepts them as conversation, Microsoft 365 mail or pasted text. Deon can describe the burr to Claude, and the skill starts by capturing his finding in structured form.